**My manager wants a justification for integrating Claude's Usage and Cost API. What would we concretely do with it?**

Five uses make the case:

- **Track usage accurately.** You get precise token counts and usage patterns, so counting tokens in responses is no longer your only measure.
- **Reconcile costs.** Finance and accounting can match internal records against Anthropic billing.
- **Watch product performance.** Measure whether system changes helped, or set up alerts.
- **Optimize for rate limits.** Tune prompt caching or particular prompts so that your allocated capacity is used efficiently.
- **Analyze further.** Go deeper than the Claude Console allows.

Mention one caveat in your proposal: this is a legacy API for Claude Console organizations, and a new integration should use the Usage and Cost Analytics API, which is in beta.